**Q: I have limited time before exams and can't pull every case myself. In Anthropic's claude-for-legal law-student plugin, how do I tell which citations most need my attention?**

Look at the tag on each citation. The law-student plugin tiers its citations so that your verification time goes where it matters. A citation that comes from the model's knowledge or from web search is tagged `[verify]` or `[verify-pinpoint]`, and it should be checked against a primary source before anyone relies on it. By contrast, a citation retrieved through the CourtListener or Descrybe research connector is tagged with its source and can be traced back. The `[verify]` and `[verify-pinpoint]` citations are the ones you have to check yourself.